# Design Note: Choices an Owner Must Make When Adopting the `anthropic` Python SDK 1.x

Most edits in a move from 0.x to 1.x of the `anthropic` Python SDK have one right answer. The ones below depend on how the project is supported and deployed, so whoever performs the upgrade should surface them to the owner.

**Python floor.** The SDK now needs Python 3.10 or later. Raising the project's minimum and adjusting its CI matrix is best proposed as a separate hunk from the requirement bump and the regenerated lockfile.

**Model for ported completions.** `completions.create`, `HUMAN_PROMPT` and `AI_PROMPT` do not work on 1.x. Porting them to the Messages API is mandatory, while the model that the new calls use is a choice.

**Reliance on sampling settings.** SDK calls cannot keep `temperature`, `top_p` or `top_k`. An exception routes the setting through `extra_body`, and it applies only to a call that pins an older model, visibly depends on the value, and still goes out under API version `2023-06-01`. Missing any condition means removal.

**Headers spelled two ways.** The SDK matches header names without regard to case, and the later entry wins. Where code counted on both lines being sent, it should send a single comma-joined value. Decoding `bytes` values with `.decode()` is a plain fix, since they now raise.

**Bedrock region and metrics.** Lacking a region, `AnthropicBedrock()` and `AsyncAnthropicBedrock()` raise `ValueError` at construction. If the deployment's region cannot be determined, list the call site as needing `aws_region=` or `AWS_REGION` and do not guess. Hardcode `"us-east-1"` only after the owner confirms that this old implicit default was in use. Flag code that read `amazon-bedrock-invocationMetrics` frames, which 1.x streams skip.